**Q: Before I swap the connect token on our Docker Compose MCP tunnel (Claude Enterprise), is there anything I should check? I was going to use one terminal for commands and finish up from another.**

Check capacity first. On Docker Compose, the switch briefly runs a second tunnel client, which reads the new connect token while the old client is still up. The tunnel must therefore be below its tunnel client limit when you start.

Also change your terminal plan, because all the steps have to run in one shell. The step that starts the second client sets the shell variables `OLD` and `NEW` to the two containers, and the step that stops the old client uses them. Run everything from the install's deployment directory.